Suppose an application declares a tool named `Bash` and receives a call to `bash`, or finds a familiar parameter arriving under a slightly altered name. Claude Sonnet 5.5 makes both slips occasionally. The code that executes tool calls, the harness, should handle such a call instead of failing fatally on it, an approach called tolerant tool-call handling.